**We're about to start sending `passthrough` user profile IDs for our existing customers, and plenty of them have Claude conversations open right now. Should we hold off until those finish?**

No, send the IDs anyway. Going from no ID to a `passthrough` ID (the `uprof_` ID of a user profile created with `access_type` set to `passthrough`) counts as a mid-conversation switch, so expect side effects in conversations already in progress.

The API can drop earlier thinking blocks, so replies come without that prior reasoning, and token counts can leave those blocks out. If you use message threads, a request to continue one returns a `404` error, after which the SDK thread helper replays the conversation in a new thread. After the rollout, keep sending each customer's same ID on every request.